**Q: Our group runs immunotherapy, chemo and targeted therapy trials. Beyond blood, liver and kidney, what toxicities does the clinical-trial-protocol skill suggest tabulating for each?**

Anthropic's skill (anthropics/healthcare repository) has an intervention-specific toxicity table in protocol Section 6.2, with a list for each class.

- **Immunotherapy:** immune-related pneumonitis, colitis/diarrhea, hepatitis, endocrinopathies (thyroid, pituitary, adrenal) and dermatitis. Management algorithms are included, covering corticosteroid dosing (prednisone 1-2 mg/kg/day), the taper schedule and resumption criteria.
- **Chemotherapy:** peripheral neuropathy (with functional impact grading), ototoxicity, cardiotoxicity (with LVEF thresholds) and mucositis/stomatitis.
- **Targeted therapy:** rash/dermatologic toxicity, diarrhea, hypertension, hand-foot syndrome and target-specific toxicities.